**Lab notebook: the first day of a Claude API latency search**

Workload: a support-ticket summarizer on the Claude API, with an eval and an approved measuring budget. A configuration here means one model, effort level and thinking setting.

**Morning.** Ran the current setup alone, twice, side by side on the same tasks. The gap between the two runs is my noise figure. The baseline's price now comes from its measured cost per request.

**Late morning.** Sent roughly twenty requests per candidate configuration, spread over the task types. I read them for three things only: whether the API accepted the settings, tokens and seconds. They price the candidates and are not a quality score. Minutes, not dollars, turn out to be the binding limit, so the plan says that. I will re-price after every stage from what it cost.

**Midday.** Caching has to be decided before the sweep. Timed one representative request shape cold against cached, with repeats, and kept it, so it becomes part of the baseline. Production had it off and this search switched it on, which means the first pass includes one uncached baseline so that caching faces the eval.

**Afternoon.** Ran the quick first pass on the subset I committed to in the written rules: stratified, large enough for my chosen percentile, hardest tickets retained.

**Evening.** Two eliminations. One configuration fell under the quality bar by more than my preset margin. Another was slower than a rival by more than the noise, with no gain in quality and no saving in cost. A third was also slower beyond the noise but cheaper than the configurations that outran it, so it is not a clear loser and stays.